The `claude-code` Dev Container Feature, which installs the Claude Code CLI, requires Node.js and npm to be available in the container. Its README in anthropics/devcontainer-features gives three ways to meet that requirement. The first is to use a base container image that includes Node.js. The second is to add the Node.js feature to `devcontainer.json`. The third is to let the `claude-code` feature attempt to install Node.js automatically, which is a best-effort step.